**My setup script runs `claude mcp add` and sometimes fails because it can't get the lock on `~/.claude.json`. Can I make it more patient? Or make it give up faster?**

More patient, yes; faster, no. In Claude Code v2.1.318 or later, `CLAUDE_CODE_CONFIG_LOCK_WAIT_MS` sets how many milliseconds a command keeps trying for the lock on `~/.claude.json` before it fails. It covers commands that add or remove an MCP server at `user` or `local` scope, such as `claude mcp add`. When the variable is unset, the command waits about 10 to 20 seconds, and setting a shorter value changes nothing. To allow a full minute:

```bash
export CLAUDE_CODE_CONFIG_LOCK_WAIT_MS="60000"
```